**The Claude API docs show `/v1/organizations/me`. I assume `me` is a placeholder and I swap in my organization ID, right? I don't know my ID yet.**

No, `me` is literal, and you send it exactly as written. The Get Current Organization endpoint, a beta entry in the Claude API reference, takes no organization ID in its path. The `me` segment resolves to the organization associated with the API key that authenticated the call.

```bash
curl https://api.anthropic.com/v1/organizations/me \
    -H 'anthropic-version: 2026-10-21' \
    -H "Authorization: Bearer $ANTHROPIC_API_KEY"
```

Not knowing your ID is therefore no obstacle. The sample 200 response for `GET /v1/organizations/me` carries an `id` field alongside `name` and `type`, so this request is one way to look the ID up.